**Designs and slide decks in the automatic copy**

From Claude Desktop 7.37095.0 on, the automatic copy of earlier third-party sessions on 3P includes the designs and slide decks you made under the previous configuration. They show under **Artifacts** when your administrator has turned on Design and Slides. A computer on which the copy already ran still gets them: the app brings them at its first start on 7.37095.0 or later, provided the automatic copy is still on.